# Briefing: The Zoom Chatbot API

**What it is.** The Chatbot API is the bot-type integration for Zoom Team Chat. Messages sent through it carry the bot's identity. They can take the form of rich cards, which hold buttons, forms, dropdowns and images.

**When to use it.** The `build-zoom-team-chat-app` skill, part of the partner-built Zoom plugin for Claude, recommends it in four cases: building an interactive chatbot, responding to slash commands, creating messages with buttons or forms, and handling user interactions.

**App type.** Only a General App (OAuth) supports chatbots. It is created in the Zoom App Marketplace (marketplace.zoom.us) through Develop → Build App. Server-to-Server OAuth should not be used, the skill warns, because S2S apps lack the Chatbot/Team Chat feature.

**Authentication.** The API requires the Client Credentials grant, and its scope `imchat:bot` is auto-added. The skill's token function sends the app's Client ID and Client Secret with `grant_type=client_credentials`:

```javascript
async function getChatbotToken() {
  const credentials = Buffer.from(
    `${CLIENT_ID}:${CLIENT_SECRET}`
  ).toString('base64');
  
  const response = await fetch('https://zoom.us/oauth/token', {
    method: 'POST',
    headers: {
      'Authorization': `Basic ${credentials}`,
      'Content-Type': 'application/x-www-form-urlencoded'
    },
    body: 'grant_type=client_credentials'
  });
  
  return (await response.json()).access_token;
}
```

**Sending.** Bot messages go to `POST https://api.zoom.us/v2/im/chat/messages`.

**Additional credentials.** Three more values are required on top of the Client ID and Client Secret. The Account ID sits under App Credentials → Development, the Bot JID under Features → Chatbot → Bot Credentials, and the Secret Token under Features → Team Chat Subscriptions.